Tier 2 of the Claude for Manufacturing plugin's access ladder, which covers community and third-party MCP servers, sets two conditions on data flow and accountability. The evaluation looks at the scope a server requests and where it sends data, and "a server that phones anywhere but the system is out." The evaluation also identifies who owns the security review, which must be a named role at the customer, settled before the server is wired in.